**When a long-running agent finishes but recalls early documents poorly**

An agent built on the Claude API with a 1M-token context window can complete a long research task without any context management and without a rejected request. Finishing does not mean that the early material was used well. The first files it read are still in the window, but they sit beneath all the later reading, and their details become harder for the model to retrieve. The closing synthesis rests on this degraded recall. The Claude Cookbook's March 20, 2026 guide to context engineering calls the effect context rot.